On Amazon Bedrock or Microsoft Foundry, a PHP developer cannot lean on the Anthropic PHP SDK to retry a request that Claude refused. The SDK's `RefusalFallbackMiddleware` covers `->beta->messages` calls, and the clients for these platforms have no `->beta` through at least SDK 1.22.0. Application code therefore detects a `stopReason` of `'refusal'` and sends the request again itself. The affected classes are `Anthropic\Bedrock\MantleClient` and `Anthropic\Foundry\Client`.

```php
if ($message->stopReason === 'refusal') {
    $message = $client->messages->create(
        model: $fallbackModel, // the provider's model ID
        maxTokens: 16000,
        messages: $messages,
    );
}
```